**Listing skills with a gcloud access token**

Developers working with Claude on Google Cloud (Anthropic managed) can see their skills by combining a gcloud access token with a URL that names their project and workspace. Those two values come from `ANTHROPIC_GOOGLE_CLOUD_PROJECT` and `ANTHROPIC_GOOGLE_CLOUD_WORKSPACE_ID`, and the token goes in the `Authorization` header.

```bash
curl https://claude.googleapis.com/v1/projects/$ANTHROPIC_GOOGLE_CLOUD_PROJECT/locations/global/workspaces/$ANTHROPIC_GOOGLE_CLOUD_WORKSPACE_ID/invoke/v1/skills \
    -H 'anthropic-version: 2026-10-21' \
    -H "Authorization: Bearer $(gcloud auth application-default print-access-token)"
```

This is the Google Cloud (Anthropic managed) form of the List Skills endpoint.